**What validation happens on a bash tool call before it executes in Anthropic's orchestration mode example?**

The Python function `handle_bash_block` inspects the input of each `bash_20250124` call from the Claude API and returns an `(output, is_error)` pair. It looks at `restart` before anything else: if that value is `True`, it answers "Shell restarted." with no error. Next comes `command`. A value that's absent, empty or not a string produces an error result. Anything else goes to `run_bash`, the function that executes the command locally.

```python
def handle_bash_block(block) -> tuple[str, bool]:
    if block.input.get("restart") is True:
        return "Shell restarted.", False
    command = block.input.get("command")
    if not isinstance(command, str) or not command:
        return "bash error: no command was provided.", True
    return run_bash(command)
```